**Got a 409 creating a plugin, but there's no `error_code` in the response, and nothing with that name shows in my plugin list. Now what?**

For `POST /v1/organizations/plugins` in the Plugins API (Claude Enterprise organizations only), a `409` lacking an `error_code` has two possible causes. Another upload using the same name and the same marketplace may still be in progress. Alternatively, the name belongs to a plugin that this API does not list, which would explain why you can't see it.

Retry with backoff first. If the `409` keeps coming back for more than a few minutes, change the `name` in the plugin's manifest and upload under that new name.